**Is there a standard MCP sampling parameter to switch off parallel tool calls? I'd like one tool request at a time.**

The core Model Context Protocol specification has no such switch. Sampling, in which a server requests an LLM generation via the client, allows the model to return several tool use requests at once as an array of `ToolUseContent`. Turning that off is left to implementations: one that wraps a provider able to disable parallel tool use MAY expose the option as an extension. OpenAI is such a provider, with `parallel_tool_calls: false`, but that parameter belongs to OpenAI's API and not to core MCP.

Since protocol version `2026-07-28`, sampling is deprecated; new implementations SHOULD NOT adopt it, and existing ones SHOULD migrate to direct LLM provider API integration.